**I'm fairly new to Claude Code hooks. Is there a way for my script to know how many tokens the model's context can hold, or do I need to hardcode that?**

There's no need to hardcode it on Claude Code v2.1.345 or later. Hook input includes a `context_window` object whose `context_window_size` field is the model's context window in tokens, such as `200000` or `1000000`:

```json
{
  "context_window": {
    "context_window_size": 200000
  }
}
```

The object is present for events such as `PreToolUse`, `PostToolUse`, `PermissionRequest`, `Stop` and `SubagentStop`. Don't read the number as the auto-compact window, because that window can be smaller than the model's context window.